**Credential and isolation rules for `anthropic_beta_claude_tag_*`**

`anthropic_beta_claude_tag_*` resources, which call a beta API, let the Anthropic Terraform provider manage Claude Tag in Slack for a Claude Enterprise organization. They authenticate with an Enterprise Admin API key; the credentials that the provider's other resources accept don't apply. Place them in their own configuration, or under their own provider block, pinned to the Claude Enterprise organization. When a configuration is shared, each of the other provider blocks needs `profile` set, since without it they can pick up the Enterprise Admin API key from `ANTHROPIC_API_KEY`.